**Q: My understanding is that the productivity plugin from Anthropic splits its memory in two, with CLAUDE.md as the working layer and a folder for the deeper stuff. Correct?**

Yes, that is how it is organized. The productivity plugin in Anthropic's knowledge-work-plugins repository describes its workplace memory as a two-tier system, handled by a skill called `memory-management`. CLAUDE.md holds working memory, and a directory named memory/ provides deep storage.

According to the plugin's README, the purpose of this memory is to teach Claude the user's shorthand, people, projects and terminology. Its illustration is the request "ask todd to do the PSR for oracle", for which the README says Claude knows exactly who, what and which deal is meant.